**Q: I already parse `chat_metrics` and `cowork_metrics`. Do I need brand-new parsers for `chat_cowork_unified_metrics`?**

You can reuse what you have. In the example response of the Claude API's List User Activity endpoint (`GET /v1/organizations/analytics/users`, Claude Enterprise plan), `chat_cowork_unified_metrics.chat` carries the same fields as `chat_metrics`, and `chat_cowork_unified_metrics.sessions` carries the same fields as `cowork_metrics`. The object records activity from when the member had Chat and Cowork unified turned on, meaning Cowork's features inside claude.ai chat. Two cases need handling: it is omitted where Chat and Cowork unified is not available, and on rows filtered by `project_id` every count in `sessions` is 0, since sessions are not measured per project.